An online tutoring company's reviewers answer flagged cases by dropping JSON files into a Google Cloud bucket. On Friday a reviewer is still drafting two replies, while a developer plans to point the workspace at different storage that evening.

The developer should wait. Those cases are Safety Cases under Enterprise Frontier Safeguards (EFS), in beta on Claude Platform, and the bucket is the workspace's customer-owned storage. Cases arrive in the folder named after the Anthropic organization ID as `<organization ID>/review-cases/<id>.json`, and responses go in `<organization ID>/review-responses/<case_id>.json`.

Before changing or removing a workspace's bucket, respond to the workspace's open Safety Cases and wait until they close. If the bucket is changed or removed first, Anthropic might not read the response file. Writing the two replies is only half of the condition: the switch happens after both cases have closed.